**Q: Finance noticed we budgeted the same rate for both Bedrock endpoint types. I thought picking a region was free. Was I wrong?**

Yes. Regional endpoints for Claude in Amazon Bedrock carry a 10 percent pricing premium over global endpoints, and the global endpoint has no premium.

The two types route differently. A global endpoint routes requests dynamically across all available regions, which gives maximum availability. A regional endpoint resolves to the single AWS region you specify, and it exists for data-residency requirements. Revise the budget by endpoint type: traffic on a regional endpoint costs 10 percent more than the same traffic on a global one.